Every month an assistant controller opens Claude Cowork, points it at the close folder and pastes the same standing directions from a note he keeps on the side. Since variance commentary comes around at each close, a Cowork project suits him better than starting over.

He creates the project from the working folder, the one on his machine that holds the actuals, prior period, budget and chart of accounts. Doing so keeps three things attached to that folder: instructions, memory and scheduled runs. His standing directions can live there as instructions, and if he later schedules the commentary to run automatically, that run stays tied to the same folder. A project is the recommended step when the task will be run every close.